**The guarantee behind a marked image**

A marked image is an image block with `"transformations": {"oversized_image": "error"}` in a Claude Messages request, and it never reaches a model in resized form. The guarantee holds in every mode of the server-side fallback beta as well. It also covers the case where the API cannot work out the image's size: such an image is rejected, not passed through. That rejection has its own wording, reporting that the image's source dimensions could not be determined, and does not use the message about downsizing.